`next_page` is the token that the legacy Usage and Cost API returns when a report for a Claude Console organization does not fit in one response. A second field, `has_more`, says whether to use it. While `has_more` is `true`, the client sends another request that carries the most recent `next_page` value, and it stops once `has_more` is `false`. The mechanism is identical on `/v1/organizations/usage_report/messages`, which reports tokens, and on `/v1/organizations/cost_report`, which reports costs in USD.